**No place for a tax number on the Claude signup form?**

A person subscribing to Claude Pro, Max or Ultra may look for somewhere to type a tax number and find nothing. There are two explanations: the address information has not been entered yet, or the address provided is not eligible for tax purposes. Once an eligible address is in place, an extra input appears. That input is the Tax or VAT ID field, and completing it is optional.